`build()` on the `HttpRequest` builder throws an `IllegalStateException` when no base URL has been set, starting with the Claude Java SDK release for API version `2026-10-21`. In v2 of the SDK, the same call succeeded and produced a request whose `baseUrl()` was `null`. Requests constructed by the SDK already carried a base URL, so the change concerns requests you assemble yourself, for example in a test of an interceptor.

```java
// Now throws IllegalStateException
HttpRequest request = HttpRequest.builder()
    .method(HttpMethod.GET)
    .build();
```